Five epochs, a batch size of 4 and a learning rate multiplier of 1.0 are the example training settings in the Claude Cookbook's August 2024 guide to finetuning Claude 3 Haiku on Amazon Bedrock. Although these are numbers, the Python code hands them to `boto3` as strings. They appear under the keys `epochCount`, `batchSize` and `learningRateMultiplier`, which gives this dictionary:

```python
{"epochCount": "5", "batchSize": "4", "learningRateMultiplier": "1.0"}
```

That dictionary is the value of the `hyperParameters` argument in the `create_model_customization_job` call that launches the job.